Analytics is a View-only admin permission in Claude Enterprise custom roles; a Manage level is not available for it. It covers usage analytics, Claude Code analytics, feature adoption metrics, and surveys, which the member can both create and view. The Analytics page is not opened from organization settings. Members reach it through Analytics in the user menu. As with other admin permissions, it takes effect only for members whose role is set to "Custom."